Chatbot builders switching from Claude Haiku 4.5 to Claude Haiku 5.5 should check system prompt adherence, and agent builders should check early stopping in long agent prompts. The two models also differ in search, effort levels, safeguard refusals, user messages sent mid-turn, verification on coding tasks and JSON output when you supply your own tools. Anthropic's guide to these eight differences is "Prompting Claude Haiku 5.5".